`view="full"` makes the memory version list include each version's `content`. It applies to Claude Managed Agents memory stores, a public beta feature in which every change to a stored text file is saved as an immutable snapshot called a memory version. Without the argument, `memory_versions.list` gives back metadata only. In the Python SDK, where `mem` is a memory in `store`:

```python
for v in client.beta.memory_stores.memory_versions.list(
    store.id, memory_id=mem.id, view="full"
):
    print(v.id, v.content)
```